Two note reorganizations failed in one week for a genealogy-research assistant, both with "memory store" in the error name, and the developer filed them as a single bug.

They are separate problems. In Claude Managed Agents, a dream (research preview on the Claude API) is an asynchronous job that rebuilds an agent's memory store from the existing store and past sessions, and its `error.type` tells the two cases apart.

`memory_store_org_limit_exceeded` is about the organization: it hit its memory-store cap while the pipeline was provisioning working storage. `input_memory_store_too_large` is about one store: the memory store passed in as input exceeds the pipeline's size limit.

For the first ticket, the developer looks at the organization's memory stores as a whole. For the second, attention goes to the size of the specific input store that the dream was given.